**Can my app notice the moment a subagent reports back to the main agent, or asks it something? I'm using Claude Managed Agents and just getting started.**

Yes. Listen on the primary thread, which is the session-level stream at `/v1/sessions/{session_id}/events/stream`, and look for `agent.thread_message_received`. On that stream, the event means a subagent sent the primary thread's agent either a report or a question.

It carries three fields you'll want: `from_session_thread_id` identifies the thread that sent it, `from_agent_name` names the agent, and `content` holds the message. The thread ID is useful because the primary agent can call several copies of one subagent, each in its own thread. One exception in this beta feature is that a child you interrupt doesn't send the report it normally sends when a turn ends.